**When table boxes from Claude land off target**

Suppose the Claude API returns bounding boxes for the tables in a scanned form, and drawing them on the scan shows every box shifted. Claude may have downsized the scan to fit the model's resolution limits, and its coordinates describe the downsized version. You could rescale each number afterward, but the more dependable fix removes the mismatch altogether: upload an image that already has the size Claude would give it. This technique, resizing before uploading, makes the returned pixel coordinates map one-to-one onto your own copy.